**Do I set up my server from scratch for every new Claude Science chat? Also, where do I see what I've connected and remove something?**

A new chat doesn't start from nothing. Claude asks to use the remote machine you used last, and you select **Allow**. If you want another machine for that chat, connect a different one from **Add compute**.

To see your machines, go to **Remote compute** at claude.ai/science. That is also where you get the steps to disconnect a machine from all chats. Until you disconnect it, a machine connected with remote control that sleeps or goes offline can reconnect to your chat by itself, even days later.